Months of accumulated notes sit behind a podcast-editing assistant built on Claude Managed Agents: preferred intro lengths, guest name spellings, which hosts dislike jump cuts. The developer would like those notes tidied automatically but fears a bad rewrite could destroy them, so he has started writing a backup script.

A dream does not put the originals at risk. Dreams, in research preview on the Claude API, are asynchronous jobs that read an agent's memory store and past session transcripts and produce a reorganized version. The input memory store is never modified. Everything the dream writes goes to a separate output memory store with its own ID, reported in the dream's `outputs` array. He can review that new store, and if the result disappoints him, discard it. The editing notes he started with stay exactly as they were.